`starting_at` is the required query parameter of the Claude API's legacy Messages usage report, `GET /v1/organizations/usage_report/messages`. It takes an RFC 3339 timestamp, and the report returns the time buckets that start on or after it. Each bucket is snapped to the start of the minute, hour or day in UTC. Its optional counterpart `ending_at`, also an RFC 3339 timestamp, keeps only the buckets that end before the given time.

```bash
curl -G https://api.anthropic.com/v1/organizations/usage_report/messages \
    -H 'anthropic-version: 2026-10-21' \
    -H "Authorization: Bearer $ANTHROPIC_API_KEY" \
    -d 'starting_at=2025-08-01T00:00:00Z' \
    -d 'ending_at=2025-08-05T00:00:00Z'
```